# Decision guide: two ways for an MCP server to start a URL mode elicitation

A Model Context Protocol (MCP) server sometimes needs the user to visit an external URL, for example to grant OAuth access to a third-party service. SEP-1036 (Final, created 2025-07-22) calls this URL mode elicitation and offers two ways to begin it. The proposal records the accepted design only, and the current specification takes precedence.

**Option A: send `elicitation/create`.** This is the ordinary elicitation request, with `mode` set to `"url"`:

```json
{
  "jsonrpc": "2.0",
  "id": 3,
  "method": "elicitation/create",
  "params": {
    "mode": "url",
    "elicitationId": "550e8400-e29b-41d4-a716-446655440000",
    "url": "https://github.com/login/oauth/authorize?client_id=abc123&state=xyz789&scope=repo",
    "message": "Please authorize access to your GitHub repositories to continue."
  }
}
```

It is the same method that form mode uses. The proposal kept a single mechanism because form and URL interactions both gather information from users, because parallel mechanisms for one job would confuse implementers and invite errors, and because `mode` is enough to tell the patterns apart.

**Option B: return `URLElicitationRequiredError`.** When a client request cannot be processed until the elicitation is completed, the server MAY answer that request with JSON-RPC error code `-32042`. This option is allowed only when the user interaction actually requires URL mode elicitation; in any other situation the server MUST NOT return it.

**How to choose.** Returning the error is equivalent to sending the request, and clients must treat both the same way. The difference is what the client learns. Option B ties the elicitation directly to a specific failed request, so pick it when you want that link to be clear. The client may then retry the failed request on its own after the elicitation completes successfully, for example once a `notifications/elicitation/complete` notification arrives.